# Code review: a file metadata lookup on Claude Platform on AWS

A pull request adds a shell step that calls Get File Metadata, from Claude's beta files API reference, through Claude Platform on AWS. On failure, the step logs only the HTTP status. The request under review is this:

```bash
curl https://aws-external-anthropic.$AWS_REGION.api.aws/v1/files/$FILE_ID \
    -H 'anthropic-version: 2026-10-21' \
    --aws-sigv4 "aws:amz:$AWS_REGION:aws-external-anthropic" \
    --user "$AWS_ACCESS_KEY_ID:$AWS_SECRET_ACCESS_KEY" \
    -H "x-amz-security-token: $AWS_SESSION_TOKEN" \
    -H "anthropic-workspace-id: $ANTHROPIC_AWS_WORKSPACE_ID"
```

**Signing: approved.** The request is signed with SigV4, AWS's request-signing scheme, through curl's `--aws-sigv4` option. `$AWS_REGION` appears in both the host and the signing string, the access key pair goes to `--user`, and the session token is sent as `x-amz-security-token`.

**Headers: approved.** The endpoint defines three optional headers: `anthropic-version` (a string), `anthropic-workspace-id` (a string) and `anthropic-beta` (an array of AnthropicBeta values). This command sends the first two and leaves out the third, which matches the documented AWS form of the request.

**Failure logging: change requested.** Recording the status alone discards the useful part. The codes `organization_on_hold`, `cmek_key_network_blocked`, `cmek_key_disabled` and `claude_code_key_creator_not_member` all arrive as HTTP 400, so the log would show the same line for each. Please keep the response body and log the value of `error.details.error_code`, which is where the specific code is reported.

**Fallback: change requested.** The endpoint may also answer with the API's general HTTP errors, so add a default case that does not assume one of those four codes.